Kwame in accounts payable needs to charge each department for its Claude use. The CSV that an Owner sent him has two dollar columns with different amounts, and he is unsure which one to sum. His company has a negotiated rate on its Enterprise plan.

The file is the spend report exported from Claude usage analytics on Team and Enterprise plans, and both columns are in USD. `total_net_spend_usd` is the cost after any discounts, credits or negotiated rates are applied, which is what the organization actually spent. `total_gross_spend_usd` is the cost before any discounts or credits. For a chargeback based on real cost, Kwame sums `total_net_spend_usd`. If his company is on a seat-based Enterprise plan with usage credits enabled, he should remember that the export reflects only spend exceeding the seat allotment.